An intermediary that rebuilds headers from scratch but copies the request body can turn a valid Claude API call into a 400 error. This happens with the beta controls for preserved thinking: the setting arrives, the `thinking-binding-controls-2026-08-01` beta that goes with it has been removed, and the request is rejected. Whether you maintain a library, a proxy or a gateway, the fix is to modify neither piece. Forward `thinking.block_binding` and the `anthropic-beta` header just as the caller sent them.